**Fetching a list of Zoom users at no more than 10 requests per second**

To look up many Zoom users while staying at 10 requests per second or fewer, each lookup can go through a queue as a function:

```javascript
queue.add(() => zoom.request('GET', `/users/${id}`))
```

Because `add` gives back a promise, mapping it over the user IDs and passing the array to `Promise.all` yields all the responses together. The partner-built Zoom plugin in anthropics/knowledge-work-plugins shows this pattern in its rate-limiting guide. The 10-per-second ceiling is the guide's description of a queue built as `new ZoomRateLimitedQueue(10, 100)`.